**I just installed the partner-built Zoom plugin from Anthropic's knowledge-work-plugins repo. I assume I can invoke its iOS Virtual Agent skill myself, the way I'd run `/start` or `/debug-zoom`?**

No. The `virtual-agent/ios` skill, which covers Zoom Virtual Agent integration on iOS, is marked `user-invocable: false`. Its frontmatter (the metadata block at the top of the skill file) lists five trigger phrases instead:

```yaml
user-invocable: false
triggers:
  - "virtual agent ios"
  - "wkwebview zva"
  - "support_handoff ios"
  - "zoomCampaignSdk:ready ios"
  - "wkusercontentcontroller"
```

The phrases range from the general "virtual agent ios" to specific technical terms such as "wkusercontentcontroller" and "zoomCampaignSdk:ready ios". The Zoom plugin's explicit slash workflows, including `/start` and `/debug-zoom`, are separate skills under `skills/`.